Mariam reviews third-party tooling for her engineering team, and before she lets developers lean on a plugin's advice about Zoom's JavaScript library, she wants to know what that advice was checked against. The partner-built Zoom plugin for Claude, kept in the GitHub repository anthropics/knowledge-work-plugins, answers this in its Rivet SDK skill. Rivet is the Zoom library that the skill describes as an orchestration layer for API calls, webhooks and OAuth. The skill lists four validated Zoom repositories:

- `zoom/rivet-javascript-sample`
- `zoom/isv-rivet-starter`
- `zoom/Rivet-Server-Sample`
- `zoom/rivet-javascript`

From these, the skill recorded which lifecycle and architecture patterns were confirmed and where the samples contradict one another or have drifted from current documentation. Mariam can open those four repositories and compare them with the skill's notes, which live in `partner-built/zoom-plugin/skills/rivet-sdk/references/samples-validation.md`.